In the root-cause-capa skill from Anthropic's Claude for Manufacturing plugin, D5 of the 8D report (Chosen corrective actions) must address D4, the root cause, specifically. Every action names the link in the causal chain that it breaks. An action attached to no link counts as an improvement instead: worth doing, but it belongs somewhere else. The skill warns that mixing improvements with corrective actions is how a CAPA, a corrective and preventive action, closes without fixing anything.